**I made a key in our key management service, but the workspace won't let me pick it**

*What am I missing? This is for Enterprise Frontier Safeguards.*

Probably the middle step, registration. Using a customer-managed key with Enterprise Frontier Safeguards (beta on Claude Platform) goes like this:

1. Create the key in your own key management service.
2. Register it with Anthropic under **Encryption keys**, on the Claude Console's Data retention page with **Organization** selected at the top.
3. Select it under the workspace's **Encryption key** setting.

A key becomes selectable once it's created and registered. Pause before saving step 3: attaching a key is permanent, and a key turns off some features. Read the limitations of customer-managed keys first.